The Primary Owner of a research bureau's Claude organization wants an alert whenever someone at the tenant level reaches in and makes a change that the bureau's own Owners could not have made. The Claude for Government Compliance API, which delivers administrative audit events, marks this case with one field. On `user.role_changed` and `user.seat_tier_changed` events, `by_tenant_admin: true` means that a tenant administrator who isn't a Primary Owner of the organization made a change that an Owner can't make. Granting the Primary Owner role is one example.

```json
"old": "owner",
"new": "primary_owner",
"by_tenant_admin": true
```

In every other case the field is absent from the event. The alert rule should therefore fire when `by_tenant_admin` is present and true, and should accept events that lack it.